Slow request hooks can turn heavy load into 503 responses on the self-hosted Agent Proxy in Claude Code. A request hook is an executable the proxy runs on requests to decide whether to pass, block, or answer them. Once the maximum number of hook runs is in progress, new requests queue, and a 503 goes back when none of the running hooks finishes inside the timeout. Keep the hook fast. The concurrency cap comes from `SELF_HOSTED_AGENT_PROXY_HOOK_MAX_PROCESSES`.